**An allowed page that loads a script from a refused host**

Say Claude opens `example.com`, which your allowlist accepts, and that page pulls a script from a host the allowlist rejects. The request can still go out. Links Claude clicks, forms it submits, redirects and images slip through in the same way. The cause is the narrow scope of the URL policy, the function passed to the browser toolset (beta, Python and TypeScript SDKs) as `url_policy` or `urlPolicy`: it inspects nothing except the URL given to `navigate`. Container egress rules, meaning network limits on outbound connections, are the control for stopping these requests.